**No spare room under the tunnel maximum**

Staying below the tunnel maximum is the ordinary way to keep a Claude Enterprise MCP tunnel from refusing tunnel clients, which wait once the limit is reached. Some installs need every client they run and can't give one up. If yours is deployed with Helm and must sit exactly at the limit, the thing to change is its rollout strategy.